**Q: How should the body of a SKILL.md file be laid out?**

SKILL.md is the file that defines a Claude skill, and its main instructions tell Claude how to execute the task. Anthropic's guide to creating Skills says those instructions should be structured, scannable and actionable. For formatting, it recommends markdown headers, bullet points for options and code blocks for examples.

The guide also gives a hierarchy for the content, in this order:

1. Overview
2. Prerequisites
3. Execution steps
4. Examples
5. Error handling
6. Limitations

This is the fourth step in the guide's process, coming after you understand the requirements, write the name and write the description.